At 2 a.m., the person watching a distributed team's incident channel has to decide whether a merge slowdown justifies waking someone.

The escalation rules in the On-Call Kit's fictional example merge-queue reference (Anthropic's anthropics/oncall-kit repository) draw the line this way. A queue that is fully stalled with depth climbing is page-severity per `ONCALL.md`. Elevated wait during a visible merge wave goes in the morning log, with no page.

The rules also set an expectation after a fix. Once a stuck head, the unmergeable pull request at the front of the queue, has been evicted, the expected resolution window is one queue cycle, about 15 minutes in the example. If depth doesn't start draining, the head wasn't the cause. Triage then goes back to the first checks "with capacity ruled in", meaning capacity is now treated as a possible cause.